Can testing start now, or must it wait weeks for Anthropic's review? An elevator-service company's developer wants to try her internal fault-report classifier on a Covered Model, meaning a model that requires data retention. The organization has Legacy zero data retention (Legacy ZDR), and its Enterprise Frontier Safeguards (EFS, in beta) application is pending.

Until the organization has a data retention exemption, which allows supported Covered Models under Legacy ZDR, those models work for it only with data retention. A pending application doesn't alter that. She can turn on 30-day retention for a workspace, and Anthropic then retains that workspace's prompts and responses.

Approval won't flip the setting back. It stays on until someone changes it on the Claude Console's Data retention page, https://platform.claude.com/data-controls/retention, so she adds that change to her list for after approval.